**Advanced Hook Use Cases (plugin-dev)**

"Advanced Hook Use Cases" is the file `references/advanced.md` inside the hook-development skill of plugin-dev, a toolkit for developing Claude Code plugins kept in the anthropics/claude-plugins-official GitHub repository. It describes advanced hook patterns and techniques for sophisticated automation workflows. Among its topics are multi-stage validation, conditional hook execution, hook chaining via state, dynamic hook configuration, context-aware prompt hooks, performance optimization and cross-event workflows.